A nightly report for a code-migration product counts every Claude Managed Agents session. Its author wrote a loop by hand that reads a cursor, sends it back, and checks for the end, and teammates using other languages have copied it.

The Claude client SDKs make that loop unnecessary. Each has an auto-paginating iterator that follows `next_page`, the cursor for the next page of results. For the beta Sessions API, these forms walk through every session:

| Language | Form |
| --- | --- |
| Python | `for session in client.beta.sessions.list()` |
| TypeScript | `for await (const session of client.beta.sessions.list())` |
| Go | `client.Beta.Sessions.ListAutoPaging()` |
| Java | `client.beta().sessions().list().autoPager()` |
| C# | `(await client.Beta.Sessions.List()).Paginate()` |
| PHP | `$client->beta->sessions->list()->pagingEachItem()` |
| Ruby | `client.beta.sessions.list.auto_paging_each` |

The iterator goes forward only, which is all a full count requires.